A wedding-planning software firm intends to let Claude compare venue websites and fill in seating charts on a spare office PC that staff still use on busy days. An engineer asks whether that machine is a suitable place for it.

The computer use tool on Claude Platform (`computer_toolset_20260801`) gives Claude screenshots plus mouse and keyboard control, and it requires a sandboxed computing environment in which Claude can safely interact with applications and the web. A shared office PC isn't set apart in that way.

Anthropic's reference implementation shows one arrangement. For security and isolation, it runs everything inside a Docker container: the virtual display, the desktop, the applications, the tool implementations and the agent loop. Port mappings on the container let the team view the environment and interact with it. The code is at https://github.com/anthropics/claude-quickstarts/tree/main/computer-use-demo.